Four products appear in the lineup of one Estonian music tech company that has zero employees: a collaborative music machine, a remote synthesiser platform, modules in the Eurorack modular synthesiser format, and a macOS app that converts gestures to MIDI control messages. The claim that the company is shipping all of these comes from the description of a Code with Claude session on claude.com, the one titled "I built an entire music tech company with Claude".